"Which address is my Okta?" asks a developer building a crop-advisory chatbot for farm cooperatives. She has typed her company's bare Okta domain into her setup notes and suspects that part of the address is missing.

She is setting up Workload Identity Federation (WIF), in which a workload trades an Okta-signed token for a short-lived Claude API access token. The value she needs is the issuer URL of the Okta authorization server, and it names the server as well as the domain:

```
https://<your-domain>.okta.com/oauth2/<auth-server-id>
```

A filled-in example is `https://acme.okta.com/oauth2/aus1a2b3c4d5e6f7g8h9`. If she relies on Okta's built-in default server, the path is `/oauth2/default`, which gives `https://<your-domain>.okta.com/oauth2/default`. Okta places this URL in the token's `iss` claim, and it is also the `issuer_url` she registers on Anthropic's federation issuer.